**The client picks the model, guided by the server**

Final choice of model in an MCP completion request rests with the client, which may lack the exact model a server wants or may prefer another provider's equivalent. The server's suggestions still carry weight, because the Model Context Protocol's security considerations say clients SHOULD respect them. A client with Gemini but no Claude models might, for instance, map `{ "name": "claude-3-sonnet" }` to `gemini-1.5-pro`. These advisory suggestions are the model preference `hints` of Sampling, a feature deprecated in protocol version `2026-07-28`.